`pdftoppm is not installed` is an error that can occur when Claude reads a page range from a PDF with Claude Code's Read tool. Page-range reads use the `pdftoppm` program to render pages, so they fail without it. Install poppler-utils with one of the commands given in the message:

```bash
brew install poppler
apt-get install poppler-utils
```

On other platforms, install a poppler build that places `pdftoppm` on your `PATH`.